`update` and `delete` on `client.beta.organization.claude_tag.bundles.domains` share a calling pattern in the Anthropic Python SDK. Both act on a domain entry, a Claude Tag Bundle rule that allows or blocks Claude's requests to hosts. The entry's `apr_` ID is the first positional argument, and the Bundle's `capp_` ID goes in the `bundle_id` keyword. `update` adds a `match` object holding the fields to change. The Claude Tag API is in beta, for Claude Enterprise organizations only, and a deletion can widen Claude's access.

```python
client = anthropic.Anthropic()
domains = client.beta.organization.claude_tag.bundles.domains

domains.update(
    "apr_01Tk7mWb4XcQ9dF2yLs8Vn3e",
    bundle_id="capp_011CZkZjLP1cWxj5EtMmdgbq",
    match={"methods": ["GET", "HEAD", "OPTIONS", "POST"]},
)

domains.delete(
    "apr_01Tk7mWb4XcQ9dF2yLs8Vn3e",
    bundle_id="capp_011CZkZjLP1cWxj5EtMmdgbq",
)
```